**Keeping the environment secret off runners behind the Agent Proxy**

To keep a self-hosted environment's secret away from the runners that sit behind Claude Code's self-hosted Agent Proxy, which is in public beta, separate the runners from the orchestrator that launches them: no runner shares the orchestrator's host. One question comes earlier in planning, which is whether the runners must register directly, as they do for a wrapper script that runs `decode-token`. The runner type for this arrangement is the on-demand runner.